**Can I edit or shorten Claude's thinking blocks before sending the conversation back to the API?**

Leave them as they came. When the thinking blocks in a Claude API request differ from what the API returned, the request can get a 400 `invalid_request_error`. Its message contains this text:

```text
`thinking` or `redacted_thinking` blocks in the latest assistant message cannot be modified. These blocks must remain as they were in the original response.
```

The start of the message tells you where to look. It opens with the position of the offending block, for example `messages.1.content.0`, which points into the `messages` array and then into that message's `content`. Compare the block at that position with the original response, and check both block types, `thinking` and `redacted_thinking`.